**Telling JSON from plain text in a Zoom chat bot's LLM reply**

An LLM reply to the Zoom plugin's sample Team Chat bot (knowledge-work-plugins, Anthropic) may be JSON or ordinary text, so the bot checks the first character after trimming:

```javascript
if (llmResponse.trim().startsWith('{')) {
  const intent = JSON.parse(llmResponse);
  return intent;
}
```

That check is wrapped in try/catch, so a parsing failure ends up at the same fallback as a plain-text reply:

```javascript
return { type: 'text_response', message: llmResponse };
```

Both the check and the fallback belong to the function called `parseIntent`.